`basic` is the `auth.type` value for HTTP Basic authentication in a Claude Tag Bundle credential. It takes `username` and `password`, and both are required and secret. Some services take their API key as the username, in which case the key goes in `username`. An empty string is a valid `password`, as in the `auth` object below. The Claude Tag API, where this type is set, is in beta and available to Claude Enterprise organizations only.

```json
{"type": "basic", "username": "YOUR_API_KEY", "password": ""}
```